# Authenticating a production app through your own back end

Claude for Foundation Models is a beta Swift package that lets apps on iOS 27, macOS 27, visionOS 27 and watchOS 27 (all in beta) use Claude through Apple's `LanguageModelSession` API. The credential is chosen with the `auth:` parameter of `ClaudeLanguageModel`.

The `.proxied` mode sends production traffic to a relay that you operate. That relay, located at `baseURL`, adds the Claude API credential on the server, so the app binary contains no key:

```swift
ClaudeLanguageModel(
  name: .sonnet5,
  auth: .proxied(headers: ["X-App-Token": "..."]),
  baseURL: URL(string: "https://api.example.com/claude")!
)
```

Every request carries the `headers` dictionary, which gives the proxy a way to authorize the caller. A proxy that needs no headers gets an empty dictionary, `[:]`.

On the server side, the proxy has three jobs. It receives standard Messages API requests, attaches a credential as `Authorization: Bearer <credential>`, and forwards the requests to `https://api.anthropic.com`. The credential can be either a Workload Identity Federation access token or a Developer API key.

The third-party risk that a proxy removes is easiest to see next to the development mode:

```swift
ClaudeLanguageModel(name: .sonnet5, auth: .apiKey("YOUR_API_KEY"))
```

Here the app itself holds a Developer API key scoped to one workspace. Anyone can pull that key out of a shipped app and send requests that are billed to your account. For that reason `.apiKey` belongs in development only, and the app moves to a proxy or to App Attest, Apple's service for proving that an installation is a genuine build, before release.